Research is messy: an agent may make a dozen tool calls and follow several dead ends before it has an answer. If all of that lands in the main agent's context window, the window fills with intermediate material. The Python Claude Agent SDK lets that work happen in a separate, isolated context window and passes back just the findings, so the main context remains clean. The mechanism is the sub-agent, a worker defined with `AgentDefinition` and invoked through the `Task` tool, and using it this way is context engineering.